Tomás, a freelance developer, has finished a login form for a client's online shop and is about to commit it. Before he does, he wants a quick check for anything an attacker could exploit, along with an explanation he can understand. Claude Code's `/security-review` command is built for this moment: it runs an ad-hoc security analysis, meaning one started on demand, from the terminal before code is committed. Tomás types it inside Claude Code:

```
/security-review
```

Claude then searches the codebase for potential vulnerabilities and gives a detailed explanation of each issue it finds. Because the analysis happens before the commit, Tomás can read those explanations and decide what to change while the work is still on his own machine.